**Denying or masking credentials for sandboxed commands (Claude Agent SDK, TypeScript)**

Commands that run in the sandbox can be denied credentials or given masked ones. Denial came first: in version 0.3.187, the Claude Agent SDK for TypeScript gained settings types for denying credential files and environment variables. Injection of masked credentials followed in 0.3.199, through `mode:"mask"` and through `injectHosts`, which is set on each credential. All of these options live under one settings key, `sandbox.credentials`.